**Browser use tool: the data boundary**

The browser use tool (`browser_toolset_20260801`) runs in a browser that your application hosts, so the session, its downloads and any uploaded files remain in your environment. Screenshots, page text and tab state cross that boundary when you return them in tool results. They become part of the Claude API request and follow the standard retention policy, or your zero data retention (ZDR) arrangement if you have one. The tool is ZDR eligible, and restrictions apply to Covered Models.